When the beta value `mid-conversation-output-config-2026-07-01` goes in the request body's `anthropic_beta` array, six models can take a mid-conversation effort change from a `system` message. They are Claude Sonnet 5.6, Claude Opus 5.5, Claude Opus 5.6, Claude Mythos 5.2, Claude Fable 5.1 and Claude Fable 5.2. Claude Opus 5, Claude Sonnet 5.5, Claude Haiku 5.5 and Claude Mythos 5.1 are absent from this list. These terms describe the per-message effort beta on Amazon Bedrock (`bedrock-runtime`).